A home-gardening advice agent keeps quoting low-quality blogs. The developer first tries adding "use reliable sites only" to the prompt, then looks for a setting that enforces it.

Claude Managed Agents (beta) provides `allowed_domains` on the `web_search` tool, an allowlist of sites that results may come from. The developer fills it with horticulture sites trusted to be accurate, and results then come only from those. Because search results include text taken from pages, the same list also decides which sites' text reaches the agent.

The list filters what comes back and leaves the outgoing query alone. Whatever the agent types as its search still reaches the search provider, no matter how short the allowlist is. The `web_fetch` tool needs its own `allowed_domains` list as well, and both should be set in every type of environment.